**Three error codes tied to Anthropic Human Review**

`human_review_on_with_external_storage`, `approval_required` and `workspace_policy_violation` can appear in `error.details.error_code` when the Admin API refuses to attach a Google Cloud Storage bucket for Enterprise Frontier Safeguards (EFS, beta), under which Anthropic Human Review is always off.

- `human_review_on_with_external_storage`: set `human_review` to type `disabled` in the same request.
- `approval_required`: obtain Anthropic's approval to turn Anthropic Human Review off.
- `workspace_policy_violation`: your organization's policy refuses the request, for example because it requires Anthropic Human Review. Change the policy first.